**Questions and answers: how the enterprise-search `search` skill reads a query**

These answers describe the instructions that the `search` skill in Anthropic's enterprise-search plugin (GitHub repository anthropics/knowledge-work-plugins) gives Claude. The skill searches all connected sources, the MCP-connected tools such as chat, email and cloud storage, from one query.

*What happens when my query could mean more than one thing?*
Claude is told to ask you one clarifying question before it searches. In the skill's example, the phrase "API redesign" prompts a numbered list: the REST API v2 redesign (Project Aurora), the internal SDK API changes, and a final option reading "Something else?"

*Can I narrow a search with filters?*
Yes. The skill recognizes five: `from:` for sender or author, `in:` for channel, folder or location, `after:` and `before:` for dates, and `type:` for content type (message, email, doc, thread, file). Claude is directed to respect your filter syntax and apply it in the way that suits each source.

*What does applying a filter per source look like?*
Each sub-query uses its tool's native search syntax. In chat, `from:` maps to the sender and `in:` maps to a channel or room. In email, `type:` maps to attachment filters or subject-line searches as appropriate.

*What if I mention a colleague by name?*
A query that names a specific person widens across tools. The skill tells Claude to search for that person's messages, docs and mentions in all sources, which covers both what the person wrote and the places where the person is mentioned.